The `attachments` and `collaborators` sub-paths of a project in Anthropic's Compliance API are both GET listings keyed by `{project_id}`. "List project attachments" returns the files and documents attached to the project. "List project collaborators" returns the users, groups and organization-wide grants on the project.

```http
GET /v1/compliance/apps/projects/{project_id}/attachments
GET /v1/compliance/apps/projects/{project_id}/collaborators
```